A developer launching a recipe-planning API for grocery chains creates a fresh workspace with safeguards enabled and assumes that every bit of Anthropic staff access will be logged from the first minute.

Being on and recording are separate moments. Access Transparency is the Compliance API record of access to your data by Anthropic personnel. For platforms offering Enterprise Frontier Safeguards (EFS), recording begins up to 2 hours after it turns on, and access during those hours might leave no record. New workspaces have the same delay: one created with EFS on has Access Transparency on before its first request, yet recording can still begin up to 2 hours later.

The developer should account for that 2-hour window when scheduling the launch. This timing holds on Claude Platform, Claude Platform on AWS, and Claude Models on Google Cloud (Anthropic managed).